"Our identity provider is registered, but where do I say what its tokens are allowed to be?" The question comes from an engineer at a laundry-pickup service whose dispatch worker is meant to call Claude through Workload Identity Federation.

Registration produced a federation issuer (`fdis_...`), an OIDC identity provider whose tokens may assert workload identity for the organization. The mapping she is looking for is a federation rule, identified by the prefix `fdrl_`. A rule maps an issuer's tokens to a service account (`svac_...`, a non-human identity) and to scopes. For the dispatch worker, the rule names the service account that the worker should act as.

Federation rules are managed through Admin API endpoints that accept only an access token with the `org:admin` scope, in the `authorization: Bearer` header. An Admin API key starting with `sk-ant-admin` cannot call them.